`Nothing pushed: the sandbox is on` and `Claude Code's sandbox is on, and` are messages from the Claude Code `/ship` command on GitLab, Bitbucket, or Azure DevOps. Both mean that Claude Code's sandbox blocks either your code host or the watch, which is Claude's ongoing work on the merge request or pull request from your session. You have two options: take the step that the message gives, or push your branch yourself.